Deciding how closely to check an AI's answer is something a person can learn to do for themselves. A confident, well-organized reply leaves that decision open, much as a doctor's advice may be accepted outright or may prompt a second opinion. For a demonstration of how to choose your own level of scrutiny, Claude Academy offers the video "Can you trust what AI tells you?"